**Can I trim the summary Claude returns before storing it? And does it go at the end of my history like a normal reply?**

No on both counts. With on-demand compaction on the Claude API (beta, header `compact-2026-09-04`), a request with `"compaction": {"type": "summarize"}` returns an assistant message holding one `compaction` block: a readable summary in `content`, plus a `signature`. Resend that block exactly as the API produced it, both fields untouched.

The returned message is a replacement. It stands in for every message that the compaction request carried, so delete those and put it in their place. In Python, with `summary` as the compaction response:

```python
history = [{"role": "assistant", "content": summary.content}]
```

On later requests, the API puts the summary where the block sits and passes each following message to Claude unchanged.